Halfway through the month, the finance lead at an online shoe retailer asks Karim whether the Facebook and Instagram spend will land on target and whether the money is going where the results are. Karim needs more than a glance at the totals.

He can turn to `meta-budget-bid-review`, a skill in the Meta Ads Skills by PaidSync.ai plugin on the Claude marketplace, which reviews Meta budgets and bid strategies. For the first question, it checks month-end pacing against the monthly budget. For the second, it looks at budget spread against results. The review also covers campaign or ad set budgets, the bid strategy, and cost or ROAS (return on ad spend) goals. Karim can supply Ads Manager exports, or use the bundled PaidSync connector to work live.